Asking too early, or asking with an outdated ID, can make existing content look absent in the Claude Compliance API. The outdated case concerns the new projects experience: once a file is saved, an ID that predates the save usually gets a 404 while the file itself is intact. The early case concerns cloud-run remote sessions, whose messages endpoint gives a 404 during provisioning because no transcript exists before the start. Such a session is described as `pending`.